`iq_deal:read` and `iq_deal:read:admin` are Zoom classic OAuth scopes that share the description "Retrieve ZoomIQ Deal information with activity". Each is associated with three Zoom IQ APIs: List deals, Get deal information, and Get deal activities. The Zoom plugin's `classic-scopes.md` reference in anthropics/knowledge-work-plugins also lists a version of each API marked [Deprecated], which brings both scopes to six entries apiece.